**What does the bid comparison table look like in Claude for Manufacturing?**

The `supplier-quote-request` skill uses one table per quantity break, with these columns: Supplier, Approval, Unit price, Extended (unit × qty), Tooling, MOQ, Lead time FA / production, Clauses, Exceptions, Validity, Readiness and Source. FA means first article, and MOQ is minimum order quantity. Readiness shows the status derived in step 13, either "ready for buyer review" or "provisional" with what is still open, and it appears in that same table. No second full table repeats approval, readiness or open requirements. The evidence for each readiness prerequisite sits in the detail below the table, where it is collapsible but never removed.